**Lab exercise: a first federated Claude API call from a virtual machine**

*Goal.* Call `claude-opus-5-6` from Python on a VM that runs SPIRE Agent, authenticating through Workload Identity Federation with a JWT-SVID, the signed token that SPIRE issues for the workload's SPIFFE ID.

*Part 1: create the Anthropic resources.* Three are needed: a federation issuer, a service account and a federation rule. Open `platform.claude.com/keys/workload-identity` in the Claude Console, click **Connect workload**, and choose **Custom OIDC**. The wizard creates all three. The Admin API accepts the same values.

*Part 2: choose how keys are found.* This lab's OIDC Discovery Provider is public, so the issuer uses discovery:

```json
{
  "name": "spire-prod",
  "issuer_url": "https://oidc-discovery.prod.example.com",
  "jwks": { "type": "discovery" }
}
```

Anthropic requests `/.well-known/openid-configuration` from that URL and follows `jwks_uri` to the trust domain's signing keys. A provider closed to the public internet would use `"jwks": {"type": "inline", "keys": [...]}` and need a key update at every SPIRE rotation.

*Part 3: deliver the token.* The SDK can read a file kept by spiffe-helper or call a token provider backed by the SPIFFE Workload API. The lab uses the file, which takes the least code and works in every SDK language. Set `ANTHROPIC_IDENTITY_TOKEN_FILE=/var/run/secrets/anthropic.com/token`, put the rule's `fdrl_...` ID in `ANTHROPIC_FEDERATION_RULE_ID`, and set `ANTHROPIC_ORGANIZATION_ID`, `ANTHROPIC_SERVICE_ACCOUNT_ID` and `ANTHROPIC_WORKSPACE_ID`.

*Part 4: run it.*

```python
import anthropic

client = anthropic.Anthropic()
message = client.messages.create(
    model="claude-opus-5-6",
    max_tokens=1024,
    messages=[{"role": "user", "content": "Name three prime numbers."}],
)
print(next(block.text for block in message.content if block.type == "text"))
```

The constructor receives no credentials because the client takes them from those five variables.